A translation-agency dashboard already renews tokens for its Linked billing connections. To save time, the developer points the same renewal routine at the new Claude account login and assumes the rules he followed before still hold.

They don't carry over. Signing in with Claude, a Beta Service on Claude Platform, has its own refresh rules. They replace the general OAuth refresh rules and token-refresh guidance, which cover billing connections only.

Under the sign-in rules, each refresh replaces the token. A token request with `grant_type` set to `refresh_token` returns a new `refresh_token`, and the old one stops working with no grace period. The login routine must overwrite the stored value as soon as the response arrives and use the new one next time. Sending the replaced token again might also end the newest tokens.